An operations lead at a regional furniture distributor keeps the company's customer records in Salesforce and uses Claude for daily writing. She wants to know whether the two can be linked and where she would go to do it.

The place to look is the Claude marketplace on claude.com, which lists a Salesforce connector at https://claude.com/marketplace/plugins/salesforce-connector. The listing is titled Salesforce and carries the tagline "Sell, serve, and operate at scale with Salesforce." On that page is an "Add to Claude" link, which opens in a new tab, so she can add the connector from the listing itself. The description on the page calls the product the Salesforce MCP Server and says that it gives teams access to Customer 360 data and Salesforce capabilities without leaving the chat.